**Q: Someone told me to use an inference profile for Claude on Bedrock. I assume I just copy the ID from the model catalog page?**

No, the main model catalog page gives you the model ID, which is a different identifier. To find inference profile IDs, open the AWS Bedrock console and look under **Cross-region inference**. That page lists the inference profiles, with a copy button beside each profile ID. Copy the one for your chosen model.

The distinction matters because not every model on Amazon Bedrock is available in every AWS region. A plain model ID fails in a region that doesn't host the model, while an inference profile routes the request to a region that does. For Claude Haiku 4.5, the profile ID is `us.anthropic.claude-haiku-4-5-20251001-v1:0`.